**The site is still unreachable after allowing it**

You've adjusted web access so that Claude can get to a site for Claude Science work. The next step is to repeat your request. Should that attempt fail too, give it a few minutes and try from a new chat. If you expected access because you configured it earlier in the standalone app, note that Claude doesn't pick up the Claude Science desktop app's network settings on its own. Claude Science in Claude is in beta.